# Design note: who checks which address in a Claude Code deployment

Address-based rules around Claude Code point in two directions, and each needs its own configuration.

**Anthropic checks our address.** When an organization enables IP allowlisting for Claude, connections to `bridge.claudeusercontent.com`, the WebSocket bridge for the Claude in Chrome extension, are tested against that allowlist by the address they come from. For proxied traffic, that is the proxy's egress address. An unlisted egress produces a partial failure: Claude Code works, but it cannot connect to the extension.

The design therefore sends the bridge host out the same egress as `claude.ai` and `api.anthropic.com`, for instance by grouping them in one Zscaler app segment or one Netskope steering policy. The alternative, for cases where such routing is impossible, is adding the bridge host's egress address to the allowlist. That is acceptable only for an address dedicated to the organization, since a shared range would admit other customers of the proxy vendor.

**We check Anthropic's address.** Cloud sessions in Anthropic-hosted environments and Code Review originate their repository connections on Anthropic-managed infrastructure. For a self-hosted GitHub Enterprise Server (GHES) instance behind a firewall, Anthropic's outbound IP addresses go on the firewall's allowlist; that access is how Anthropic infrastructure clones repositories and posts review comments.

**Self-hosted sessions keep the second rule.** Running Claude Code sessions in a self-hosted environment is no reason to delete those entries. The repository picker and other hosted pre-session flows still reach GHES from Anthropic's side, as does Code Review.